**An `@Claude` mention as the test after a reinstall**

A mention of `@Claude`, posted anywhere in the Slack workspace, verifies whether a reinstall of the Claude app (Claude Tag) worked. If it did, the mention gets a reaction and a reply. A different outcome is a reply saying the workspace isn't set up. That reply means the workspace needs to be paired again with the Claude organization. Pairing is the step that links a Slack workspace to a Claude organization, and a Slack workspace admin starts it by running `@Claude connect`.